One export calls the campaign "Spring_Promo" and another calls it "spring promo 2." The email file is laid out differently from the search file, and a few cells are simply blank. Noor, an intern at a cosmetics brand, has set aside two days to tidy everything before asking Claude for an analysis.

She can skip the cleanup. Claude handles messy data, including mixed formats, inconsistent naming and incomplete fields, so the campaign files can be uploaded as they are. Noor's two days are better spent on coverage: tracking down the social numbers she doesn't have yet and gathering comprehensive information from each channel the brand advertises on. With the files collected, she attaches them to a Claude chat and asks for the performance analysis.